# Questions and answers: stopping and removing an installed artifact app

These answers apply to artifacts installed as desktop apps through Claude Desktop's Install as app feature (beta).

**I closed the window. Why is the app still running?**
Apps with a macOS menu bar item or a Windows system tray icon continue after the window closes. On macOS, quit from the Dock or press Cmd+Q while the app is active. On Windows, choose "Exit" in the tray icon's menu.

**How do I take back a permission but keep the app?**
On macOS, with the app open, click its name in the menu bar and select "Permissions." On Windows, right-click the title bar or press Alt+Space and select "Permissions." A third route, while the app is open, is File > Apps in Claude Desktop. The same menu holds "Report Artifact" if it's available.

**What happens when I turn off full access to the computer?**
Save first, because the app can reload or close. The programs it started stop, apart from any that separated themselves from it. Changes the app already made remain.

**The owner stopped sharing the app with me. Do its programs stop?**
Yes, though it can take up to about 20 minutes, and longer while Claude can't check because it's offline, signed out, or using another organization.

**How do I uninstall?**
In Claude Desktop, go to File > Apps, select the app, and select "Uninstall." On macOS the app moves to the Trash, and on Windows its shortcuts are removed. Remove any Dock, taskbar, or Start pin yourself. Uninstalling clears the permissions you allowed and leaves the artifact in place. If the artifact is deleted, taken down, or no longer shared with you, Claude usually offers to uninstall the app when you open it.